**A first cached request that is no faster**

When a Claude API request with caching newly enabled takes about as long as an uncached one, that is expected. The initial call has nothing to read yet: it has to process every token, and it writes them to the cache as it goes. The speedup arrives on subsequent calls, which pull the stored tokens instead. The Claude Cookbook tutorial of August 14, 2024, using `claude-sonnet-4-5`, presented this two-call requirement as the key insight about prompt caching, with each call sending the same `"cache_control": {"type": "ephemeral"}` setting.